`client.beta.agents.create` and `client.beta.sessions.create` divide GitHub setup between them in Claude Managed Agents (beta). The agent call declares the GitHub MCP server and the tools, with no auth. The session call attaches the vault holding the GitHub MCP OAuth credential through `vault_ids`, and mounts the repo through `resources`. The session half in TypeScript:

```ts
const session = await client.beta.sessions.create({
  agent: agent.id,
  environment_id: envId,
  vault_ids: [vaultId],
  resources: [
    {
      type: 'github_repository',
      url: 'https://github.com/owner/repo',
      authorization_token: process.env.GITHUB_TOKEN,
    },
  ],
});
```